**Q: Why shouldn't I run the `ant` CLI admin sign-in in the same terminal where I develop my Claude app? It feels like overkill to open another one.**

The commands alter that terminal's environment. They unset `ANTHROPIC_API_KEY` and export an `org:admin` token as `ANTHROPIC_AUTH_TOKEN`, after which the SDK and `ant` in that shell send the admin token on every call. A shell kept for administration contains those two changes, since `unset` and `export` affect only the shell where they ran.

Reversing them is simple. Either close the shell, or keep it open, unset `ANTHROPIC_AUTH_TOKEN`, and set `ANTHROPIC_API_KEY` again if you use it.

One change isn't contained: the login also makes `admin` the active profile for your other shells, so switch that back separately.